**Once a user types something to my Zoom Team Chat bot, how do I pass it to a language model and get the answer back into the chat?**

Handle the `bot_notification` webhook, which Zoom sends for slash commands and direct messages. The example in the Team Chat webhook guide of the partner-built Zoom plugin for Claude hands `cmd`, the user's input, to a processing function such as an LLM call. It then sends the result to `toJid`, the channel or DM to answer, and returns status 200:

```javascript
async function handleBotNotification(payload, res) {
  const { toJid, cmd, accountId, userName } = payload;
  
  console.log(`${userName} sent: ${cmd}`);
  
  // Process command (e.g., call LLM)
  const response = await processCommand(cmd);
  
  // Send response
  await sendChatbotMessage(toJid, accountId, {
    body: [{ type: 'message', text: response }]
  });
  
  return res.status(200).json({ success: true });
}
```

The same guide warns that Zoom expects a 200 within 3 seconds, so slow LLM calls should run after responding.